Picking a model for a Messages API workload that must skip up-front reasoning narrows the choice to a fixed list. Two Haiku IDs qualify, `claude-haiku-4-5-20251001` and `claude-haiku-5-5`, along with three Sonnet IDs, `claude-sonnet-4-6`, `claude-sonnet-5` and `claude-sonnet-5-5`. Opus adds `claude-opus-4-5-20251101`, `claude-opus-4-6`, `claude-opus-4-7`, `claude-opus-4-8` and `claude-opus-5`. These are the models on which Claude Platform supports turning off thinking; Claude Sonnet 5.6, which always thinks, is not among them.